**Runner update procedure before an Agent Proxy key**

The runner update for Claude Code's self-hosted Agent Proxy (public beta) brings a self-hosted environment's runners to v2.1.352 or later before its first Agent Proxy key is issued. It has three steps:

1. Prepare the runners for the update.
2. Update Claude Code.
3. Replace each running runner, or stop it if it's an on-demand runner.

Step 3 is disruptive. A runner that is replaced or stopped interrupts its sessions, and those sessions can lose unpushed work.